**I manage our engineering budget and I'm nervous about an AI reviewer running on everything. What can I do as an admin to keep Code Review spending in check?**

Claude Code's Code Review, which runs agent-based bug reviews on pull requests (PRs), gives admins several controls over spend and usage. Monthly organization caps let you define the total monthly spend across all reviews. Repository-level control lets you enable reviews only on the repositories you choose, so it need not run on everything. An analytics dashboard tracks the PRs reviewed, the acceptance rate and total review costs.